**Q: I figured that copying in the RSVPify connector for Claude is limited to duplicating a whole event. True?**

No. The RSVPify connector, which lets Claude act in the RSVPify event operations platform, does have a `clone_event` tool, but its Claude marketplace listing shows cloning tools named for other items as well. They include:

- `clone_block`
- `clone_campaign`
- `clone_event`
- `clone_form`
- `clone_seating_chart`
- `clone_section`

Alongside the event itself, the tool names cover blocks, campaigns, forms, seating charts and sections. Each of these tools begins with the `clone_` prefix, followed by the kind of RSVPify item it is named for.